Users of a home-repair app give each answer a thumbs up or down, and the developer splits those ratings by model: `claude-fable-5-2` or its backup. The split relies on finding a `fallback` block in the response content, and some backup answers end up credited to the wrong model.

With the Claude API's beta `fallbacks` parameter, `fallback` blocks mark only the points where a model ran and declined on that turn. Sticky turns, served by the fallback model under sticky routing, omit them. The served-by signal that also covers sticky turns is a `fallback_message` entry in `response.usage.iterations`:

```typescript
const fallbackRan = (response.usage.iterations ?? []).some(
  (entry) => entry.type === "fallback_message",
);
if (fallbackRan && response.stop_reason !== "refusal") {
  console.log(`Served by ${response.model}`);
}
```

This TypeScript check substitutes an empty array when `iterations` is absent. It is paired with `stop_reason` because the fallback model can itself refuse.